**Five forms an in-meeting Zoom App can take**

Five is the number of app types available to someone planning a Zoom App for meetings, according to the Zoom plugin in Anthropic's `knowledge-work-plugins` repository. An app can sit in a panel next to the meeting (sidebar app), take the full screen (immersive app), overlay a virtual camera (camera mode), share state (Collaborate) or run with no visible interface (background app). The classification appears in the App Types table of the plugin's In-Meeting Apps guide.